On launch day, a museum's visitor-guide app sent Claude Opus 5.6 its long exhibit catalog for the first time with reuse switched on, and that request's input cost more than the listed input rate. The developer suspected a billing error.

The charge is a cache write, part of prompt caching on the Claude Messages API. Storing a prompt prefix (the opening part of the prompt) for reuse costs more than ordinary input, and the premium depends on the TTL, the time the entry lives. Tokens written with a 5-minute TTL cost 1.25 times the base input price, and tokens written with a 1-hour TTL cost 2 times that price.

For Claude Opus 5.6, base input is $4 per million tokens, so a 5-minute write is $5 and a 1-hour write is $8. Later requests that reuse the catalog pay the cache read price, which differs by model.